Deciding which regulatory items cross a team's materiality threshold needs neither the web nor MCP in Anthropic's Reg Monitor template from claude-for-legal. The step computes over JSON already produced by `feed-reader`, the worker that handles untrusted feeds, together with the on-disk regulatory-legal configuration. That step is `materiality-filter`. It shares a tier with the orchestrator, a tier kept away from untrusted documents and given `Read`, `Grep`, `Glob` and `Agent`, and only the orchestrator there may use the gdrive connector.